# Worked Example: Reorganizing a Contract Packet with PDF Tools

A lawyer has three contract PDFs on her computer and wants one ordered packet, plus a separate file for a schedule buried inside it. She works in Claude Desktop with PDF Tools, a Claude marketplace package for local PDF operations.

**Combining.** She asks Claude to join the three files, and `merge_pdfs` produces a single document.

**Reviewing.** The merged packet opens in the interactive viewer, which provides page navigation, zoom, search, text selection and fullscreen. Any form fields appear in a sidebar along with their fill status.

**Fixing the pages.** Two pages are sideways and one is a duplicate. The viewer's visual page management lets her reorder, rotate and remove pages before saving. Rotation is also available through `rotate_pdf_pages`, and a full page plan can be applied in one pass.

**Finding the schedule.** PDF Tools favors bounded steps over one brittle operation on the whole document. Claude runs `search_pdf_text`, which returns page-numbered snippets, and then confirms the match by reading only those pages with `read_pdf_pages`. For a visual check, `render_pdf_page` and `render_pdf_region` are available.

**Separating it.** `split_pdf` can divide a file by exact page ranges or at regular intervals. She knows the schedule's pages from the search, so an exact range fits.

**What happened to her originals.** The page organization tools save their output as a new file, so the three contracts she started with are intact. All edits stayed local. For changes made to the same file, PDF Tools relies on active-document tracking and automatic backup behavior.